**Mock input for Claude Code status line scripts**

Mock input is a hand-written JSON object piped into a status line script to test it. Claude Code gives the script JSON session data on stdin and displays whatever it prints, so `echo` can stand in for Claude Code. The sample here supplies `model.display_name`, `workspace.current_dir`, `context_window.used_percentage` and `session_id`:

```bash
echo '{"model":{"display_name":"Opus"},"workspace":{"current_dir":"/home/user/project"},"context_window":{"used_percentage":25},"session_id":"test-session-abc"}' | ./statusline.sh
```